**Q: I'm building an output that summarizes our skills with the Anthropic Terraform provider. What fields do I get per skill from `anthropic_beta_skills`, and are there any dates among them?**

The `anthropic_beta_skills` data source returns a list named `items`, and each entry has six read-only attributes: `id`, `display_name`, `latest_version_id`, `source`, `created_at` and `updated_at`. The last two are your dates. Both are strings holding ISO 8601 timestamps, with `created_at` recording when the skill was created and `updated_at` recording when it was last updated.

```hcl
data "anthropic_beta_skills" "all" {}

output "skill_dates" {
  value = [
    for s in data.anthropic_beta_skills.all.items : {
      id      = s.id
      created = s.created_at
      updated = s.updated_at
    }
  ]
}
```